`reference/examples/example-report.md` is a file in the review-reputation skill, part of the small-business plugin in Anthropic's knowledge-work-plugins GitHub repository. It holds a worked example report for a sample business, Okonkwo Mechanical. The owner, Ray Okonkwo, asks: "What are people saying about us? Our Google rating dropped and I don't know why." The rest of the file shows the report that the skill produces in answer, covering Apr 28 to Jul 27, 2026.